With the Rate Limits API, an organization on Claude Platform can read the rate limits configured for itself and for its workspaces, and it can set rate limits for workspaces. Claude Models on Google Cloud (Anthropic managed) lists just the endpoints that read limits:

* `GET /v1/organizations/rate_limits`
* `GET /v1/organizations/workspaces/{workspace_id}/rate_limits`

The first covers the organization, and the second covers the workspace named in the path.